**Q: If I run a purchase agreement through Revalidata Contracts, what do I get back, and can I assume it caught every deadline?**

You cannot assume that. The Claude marketplace listing for Revalidata Contracts states plainly, "It can miss dates," and says that how often this happens is measured and published at https://revalidata.com/accuracy.

As for the output, the listing says the plugin lists each deadline and critical date it finds in the contract. Each item gives the date and what happens if that date is missed. It also gives the passage the date was read from, but only where a passage was captured, so the quoted text may be absent for some items. The result is a list of the dates Revalidata found, which may not be every date in the agreement.